# Worked example: preparing a print launch on Big Cartel

Suppose an illustrator sells prints through a Big Cartel shop and plans a small release. The Claude marketplace plugin BigCartel Sales & CRO Skills - Automations.app is relevant because its listing includes limited drops and launch pages among the areas it helps improve. The same list covers product pages, mobile navigation, shipping clarity, checkout, discounts and opt-in signup flows.

**Building an audience.** The illustrator starts with `grow-big-cartel-email-signups`, which helps grow an opted-in email list, meaning subscribers who agreed to receive messages. The skill covers launch alerts, consent and welcome drafts, and its inline or popup forms are optional. If the illustrator decides to use Poptin, the skill also offers Poptin installation planning.

**Preparing the listing for the print.** Next comes `improve-big-cartel-product-pages`, a skill meant for artists, makers and independent shops that want better product-page conversion. It addresses photos, variants, sizing, price and stock, along with accurate product copy. For this release, a variant could be a second print size.

**Checking the phone experience.** The illustrator then turns to `improve-big-cartel-mobile-navigation`. The skill aims to make the storefront easier to shop on mobile by clarifying home and category paths, making product cards accessible and keeping calls to action nonblocking.

**Measuring the outcome.** After the release, the illustrator wants to know how it performed. According to the plugin's listing, it measures orders and profit using small-shop-friendly scorecards.

The order of steps here is the illustrator's own choice for this example.